Hana writes the company-wide instructions and tool rules that every developer's Claude Code receives. While drawing a diagram of where that text travels, she ends the arrow at the laptops and marks it finished.

The arrow can go further. In Claude apps gateway, these are managed settings, and they flow from your gateway YAML to the Claude Code CLI. Claude Code then sends some of them to the model, so those settings can reach Anthropic when your prompts do. Examples are:

- permission rules
- auto mode settings
- instructions in the `claudeMd` key

Whether prompts reach Anthropic depends on the configured upstreams. Anthropic processes requests sent to the Claude API, Claude Platform on AWS, Claude Models on Google Cloud (Anthropic managed), and Microsoft Foundry. Hana should extend the diagram so that these settings follow the same path as the prompts.